The Function Health connector lets a Function member ask Claude about lab results in ordinary language. With the connector enabled, the prompt "Summarize my overall Function lab results" gets a health summary. The prompt "Which health categories are most out of range in my labs?" helps the member decide where to focus. The connector is available to Claude Pro, Max, and Ultra users in the United States.